**"A dial worth turning" or "a parameter worth varying"?**

The second phrase says what it means, while the first displays the writer. Figurative wording of that kind makes readers do extra work, and it is imprecise because a metaphor carries associations nobody intended. To steer Claude Fable 5.1 toward the literal option, describe the fault in the prompt: flourish and metaphor replacing direct statement, as in "this point earns its keep" for "this point still matters." Then tell the model to choose the literal phrase when one exists. The fault is named mannered prose, and the short request "Please remove all mannered prose." tends to work as well.